**Listing and archiving federation rules from Go**

A Go program that wants an organization's federation rules issues GET /v1/organizations/federation_rules and receives a `*pagination.PageCursor[anthropic.FederationRule]`; in the Anthropic Go SDK that request is `client.Organization.Federation.Rules.List`, whose query type is `anthropic.OrganizationFederationRuleListParams`. Archiving a rule is a POST, sent to /v1/organizations/federation_rules/{federation_rule_id}/archive, and the response is a `*anthropic.FederationRule`. The method for it is `client.Organization.Federation.Rules.Archive`.

```go
// query is an anthropic.OrganizationFederationRuleListParams
page, err := client.Organization.Federation.Rules.List(ctx, query)

archived, err := client.Organization.Federation.Rules.Archive(ctx, federationRuleID)
```